**Design note: fire risk ratings from satellite images with the Claude API**

**Goal.** A home insurance company can automate fire risk assessments by sending satellite imagery to Claude for analysis instead of sending inspectors to every property. The system looks for dense, close-packed trees near the residence, difficult access routes for emergency services, and branches overhanging the residence.

**Rejected option.** A prompt such as "provide a fire risk score" is too simple. Detailed guidelines, one-shot or multi-shot examples, and smaller steps can dramatically improve Claude's accuracy on images, and a structured prompt yields much more accurate and useful assessments.

**Chosen prompt structure.** The prompt lists five numbered steps:

1. *Residence identification:* find the largest roofed structure and distinguish it from garages, sheds and pools.
2. *Tree overhang analysis:* estimate the share of roof covered by branches (0-25%, 25-50%, 50-75%, 75%+).
3. *Fire risk assessment:* evaluate ember catch points, continuous fuel paths, and proximity to chimneys or vents if visible.
4. *Defensible space identification:* look for continuous canopy and fuel ladders, which are vegetation that can carry fire from ground to tree to roof.
5. *Fire risk rating:* assign a rating from 1 to 4.

| Rating | Level | Criteria |
|---|---|---|
| 1 | Low Risk | No branches overhanging the roof, good defensible space |
| 2 | Moderate Risk | Overhang <25% of roof, some separation between canopies |
| 3 | High Risk | Overhang 25-50% of roof, connected canopies, multiple vulnerability points |
| 4 | Severe Risk | Overhang >50% of roof, dense vegetation against structure |

**Output format.** The prompt closes by asking for one summarizing sentence per step, with the numerical rating as the final response.